# Questions and Answers: Running the Research Step of the Clinical Trial Protocol Skill

These answers cover Step 1, the research step, of the Clinical Trial Protocol skill for Claude Code in Anthropic's `anthropics/healthcare` repository.

**What has to be available beforehand?**
The step lists one required file, `waypoints/intervention_metadata.json`, and one required tool, the ClinicalTrials.gov MCP Server.

**What does Claude take from that file?**
Reading it is the first action. The file supplies the intervention's name, description and type (device, drug or biologics), along with the indication, target population, initial context and discovery clarifications.

**How does a user follow the research as it happens?**
The instructions require Claude to always report regulatory research actions. A database query is announced as `🔍 Searching [DATABASE] for [terms]...`, a document review as `📄 Reviewing [TYPE]: [name/number]...`, and a regulation lookup as `📋 Checking [CFR REF] for [purpose]...`. A successful search is reported as `✓ Found [N] results: [summary]`.

**What is shown when a search comes back empty?**
The prescribed line is `⚠️ No direct matches. Expanding search to [alternative]...`, which names the alternative being tried next.

**Where does the skill look up device identifiers?**
It points to GUDID, at https://accessgudid.nlm.nih.gov/.

**Which regulations cover quality systems and devices in general?**
Quality system requirements are looked up in 21 CFR 820 (QSR), and general device regulations in 21 CFR 800-1299. These two entries sit with GUDID in the "Other" category of the skill's device resource table, apart from the entries for classification, the 510(k), De Novo and PMA pathways, and IDE/Clinical matters.